An engineer on an IT helpdesk bot wants the transcript to show a small notice, such as "one model stopped here and another took over", at the point where it happened. His bot calls Claude Fable 5 with server-side fallback to Claude Opus 4.8 (beta header `server-side-fallback-2026-06-01`, on the Claude API or Claude Platform on AWS).

The Messages API response already marks each switch point with a content block:

```json
{ "type": "fallback", "from": { "model": "claude-fable-5" }, "to": { "model": "claude-opus-4-8" } }
```

With the Anthropic Python SDK, he walks `response.content` and collects each hop that ran and was blocked:

```python
def fallback_hops(response):
    hops = []
    for b in response.content:
        if getattr(b, "type", None) == "fallback":
            d = b.model_dump() if hasattr(b, "model_dump") else dict(b)
            hops.append((d["from"]["model"], d["to"]["model"]))
    return hops
```

These blocks show boundaries only. A turn routed straight to the fallback model after an earlier fallback has none, so `usage.iterations` is the check for who served it.